Dana manages laptops for a state transportation agency. She pushed Claude Desktop settings on Friday, but on Monday an engineer opens the app and sees only the claude.ai login, with no way to pick the agency.

In a Claude for Government rollout, a missing **Sign in with your organization** option means the configuration never reached Claude Desktop. The profile may not have been delivered, a key name may be misspelled, a value may be in the wrong location or registry type, or the app was not relaunched after the change.

Dana first verifies delivery in her management console. She then checks a diagnostic report: from **Help**, she chooses **Troubleshooting**, then **Generate Diagnostic Report**, and clicks **Export to file**. In the `.zip`, `managed-config.txt` shows what the app read; if that file is absent, nothing arrived. After correcting the problem, she fully quits the app and reopens it.